`/review-fi-portfolio` is a slash command in the LSEG Financial Analytics Plugin, a partner-built plugin kept in Anthropic's GitHub repository anthropics/financial-services. Its output is a consolidated risk and return report for a fixed income portfolio. To build that report, the command prices every holding, adds reference data about each bond, projects the cashflows, and stress tests the portfolio under interest rate scenarios. The command file lives at `plugins/partner-built/lseg/commands/review-fi-portfolio.md`.